**Q: Which OpenTelemetry calls in the Claude Admin API stay blocked for a Console Admin API key after an admin allows keys to do sensitive actions?**

The ones that add, change, or delete a destination, or change which workspaces it covers. Each path below follows `https://api.anthropic.com/v1/organizations`:

```
POST   /telemetry_destinations
POST   /telemetry_destinations/{destination_id}
DELETE /telemetry_destinations/{destination_id}
POST   /telemetry_destinations/{destination_id}/workspaces/{workspace_id}
DELETE /telemetry_destinations/{destination_id}/workspaces/{workspace_id}
```

Turning on **Allow API keys to perform sensitive actions** in the Claude Console doesn't open these to a Console Admin API key, since that key doesn't belong to a user or service account. Send them with an access token that has the `org:admin` scope. For a tool that takes only an API key, use a personal key or service account key scoped to the organization, with the setting on.